To find out programmatically which rate limits apply to a Claude Platform organization or to its workspaces, a developer calls a report endpoint and can apply filters to the report. Both the organization level and the workspace level have such reporting. These endpoints make up the Rate Limits API, part of organization management on Claude Platform.